Copies of a Claude API Workspace's transcripts, along with Anthropic's safety findings about them (called cases), are made only when the Workspace directs them to External Storage. That arrangement is shown as type `external`, and `external_storage_id` identifies the destination. Type `internal` shows the opposite: External Storage isn't used and nothing is copied. If the setting was changed recently, the new value might not be in effect yet. This setting is `transcripts_storage` in `inference_data_privacy`, which the beta Create Workspace endpoint returns given the `anthropic-beta` value `efs-2026-10-01` and an enabled feature.